**Finding when a control was attested and what was said**

To learn when someone attested to a security control, who did it and what note they left, read the control's entry in the Claude Compliance API security posture response. The time is an RFC 3339 UTC string, `attested_at`. The person is in `attested_by`, the note of up to 2,000 characters is in `comment`, and `state` tells whether the attestation holds. These four fields form the `attestation` object. An empty note has two possible causes: nothing was written, or `comments_status` is not `available`, as in this abridged response, where every `comment` is `null`.

```json
{
  "type": "security_posture",
  "comments_status": "not_enabled"
}
```